**The Clear button for Cowork monitoring**

The Clear button, under Monitoring in Organization settings > Data and privacy, removes the OpenTelemetry collector settings for Cowork monitoring (Team and Enterprise plans). If the Content capture checkboxes show, it also removes the saved selection of content. New chats and new sessions in the cloud then send no events. New Cowork sessions on a user's computer send none once Claude Desktop has loaded the change, and until then they can still send events to the removed collector.